Controlling egress in one's own infrastructure does not restrain an agent's web tools in Claude Managed Agents. `web_search` and `web_fetch` execute on Anthropic's servers, and a self-hosted environment (`config: {type: "self_hosted"}`) sets no limit on them. The same is true of an environment whose network policy is `unrestricted`. For a job that has no use for the web, the control to reach for is on the tools themselves: set `enabled: false` on each one.